A supervising analyst wants to recompute the profitability and cash lines in a draft report by hand before signing off. The charts were made with the initiating-coverage skill in Anthropic's anthropics/financial-services repository, whose Task 4 (Chart Generation) states each formula and the tab of the Task 2 financial model that supplies it.

Gross margin, shown in chart_10, is Gross Profit / Revenue. EBITDA margin, shown in chart_11, is EBITDA / Revenue, where EBITDA is earnings before interest, taxes, depreciation and amortization. Both come from the Income Statement tab. Free cash flow, shown in chart_12, is CFO minus CapEx, meaning cash flow from operations less capital expenditure, and it comes from the Cash Flow Statement tab.

The check therefore needs two tabs: two divisions on the Income Statement and one subtraction on the Cash Flow Statement. All three charts are required.